**Q: I keep putting off a proposal I have to write. Does Anthropic publish anything that gets Claude to work on a document like that with me, step by step?**

Yes. Anthropic's GitHub repository anthropics/skills includes the doc-coauthoring skill, at `skills/doc-coauthoring/SKILL.md`. A skill is a folder of instructions, scripts and resources that Claude loads dynamically for a specialized task. This one guides users through a structured workflow for co-authoring documentation, proposals, technical specs, decision docs and similar structured content, so a proposal is squarely within its scope. Its description names three aims: helping you transfer context efficiently, refining the content through iteration, and verifying that the doc works for readers.